Audience members watching a chess club's streamed matches see a blank window while they wait to get in. Ingrid, who develops the club's Windows viewing app, wants her code to be told whenever a watcher's progress in joining changes, so the window can say something useful.

The Zoom Video SDK for Windows provides `onStreamingJoinStatusChanged` for this. It is one of the broadcast streaming callbacks on `IZoomVideoSDKDelegate`, the interface an app implements to receive SDK events, and it is called when a viewer's join status changes. Its single parameter is a `ZoomVideoSDKStreamingJoinStatus`.

```cpp
void onStreamingJoinStatusChanged(ZoomVideoSDKStreamingJoinStatus status) override {
    // Called when viewer's join status changes
}
```

The other callbacks in that group, such as `onStartBroadcastResponse` and `onStopBroadcastResponse`, are called when start and stop responses are received. The one about the viewer is `onStreamingJoinStatusChanged`, so Ingrid reads `status` there and updates the waiting window.